The moment setup passes on an MCP tunnel install in Claude Enterprise, contact an Owner. Until the token used for setup is revoked or reaches its expiry, anyone who has it can still add a certificate authority (CA) to the tunnel or revoke an existing one. Ask the Owner to open the tunnel's page and revoke the token in the **Setup tokens** area.